Claude Cowork, which Anthropic describes as offering agentic capabilities for non-technical knowledge work, has become part of how Advantage Solutions communicates. Anthropic's case study points to the company's first-ever shareholder letter as an example. Dave Peacock, CEO of Advantage Solutions, ended that letter with a public AI diligence statement covering Claude's role in refining it.